**Tres Finance Exchange Integration Guide in tres-wallets-upload**

The Tres Finance Exchange Integration Guide is a help article at https://help.tres.finance/article/integrating-your-exchange-accounts-with-tres-finance. The tres-wallets-upload skill, part of the TRES Finance plugin for Claude Code, has Claude show this link at two points in its exchange flow. Step EX-1, the introduction, displays it and asks the user to review the guide before an exchange is connected. Step EX-3, where credentials are collected, displays the same link again before asking for any values.